**Duplicates step in the import wizard**

The **Duplicates** step belongs to the import wizard in Claude Desktop on third-party (3P), the wizard that copies claude.ai conversations and projects into the app. It comes after the import has finished and handles imported projects whose name matches a project already in Claude Desktop. For each such duplicate it gives two choices: **Merge into existing** or **Keep separate**. You decide project by project, so one duplicate can be merged while another is kept apart.